**We're arguing about what "response time" means for our streaming Claude app. The total number doesn't match how fast it feels. What should we log?**

Log three times, as Anthropic's latency optimization cookbook does for streamed Claude API replies. "First thing on screen" is the earliest thinking or answer text to arrive. "First answer text" counts only the answer. "Done" is the end of the reply, also called time to last token (TTLT). In the Python code, `marks` holds seconds since sending under the keys `thinking`, `text` and `done`, and the first two are left out when no such text came:

```python
"first thing on screen, s": min(marks.values()),
"first answer text, s": marks.get("text", marks["done"]),
"done, s": marks["done"],
```

When a reply contains no answer text at all, the end-of-reply time stands in for the first-answer time.